# Code review: a computer use agent moving to Claude Fable 5.2

This Python change was proposed for an agent that calls the Claude API. The agent also uses the advisor tool (beta), in which the main model, called the executor, gets advice from a second model.

```python
model = "claude-fable-5-2"          # was "claude-fable-5-1"
advisor_model = "claude-fable-5-1"  # the advisor tool's `model`
computer_tool_type = "computer_20251124"
```

**Blocking: the computer tool.** Claude Fable 5.2 and Claude Mythos 5.2 answer a `tools` entry of type `computer_20251124` with a 400 error on every platform except Amazon Bedrock. This agent isn't on Bedrock. Declare the toolset, with no `name`, display dimensions, or computer use beta header, and update the agent loop for it:

```python
computer_tool = {"type": "computer_toolset_20260801"}
```

**Blocking: the advisor.** A Claude Fable 5.2 executor takes only `claude-fable-5-2` or `claude-mythos-5-2` as its advisor. The Claude Fable 5.1 advisor above returns a 400 error, and Claude Mythos 5.1 would too.

```python
advisor_model = "claude-fable-5-2"
```

**Check: the output limit.** If `max_tokens` was sized tightly for Claude Fable 5.1, revisit it. Thinking is charged against that limit, so Claude Fable 5.2 can finish with `stop_reason: "max_tokens"` having produced a `thinking` block and no text. The risk is greater if a prompt line was what kept Claude Fable 5.1 from thinking. Increase the limit or pick a lower effort level.

**Check: capacity.** Look up the rate limits before this ships. Claude Fable 5.1 and Claude Fable 5 share one rate limit, while Claude Fable 5.2 has a separate one of its own.